**I'm in HR, not a lawyer. I assume the claude-for-legal worker-classification skill just refuses to help me until I hire counsel. Is that right?**

Not quite. When the Role in the employment-legal plugin's configuration is Non-lawyer, the `worker-classification` skill in Anthropic's claude-for-legal repository tells Claude to ask: "Have you reviewed this classification call with an attorney?" Only the final call is held back. Claude is instructed not to produce a final "IC viable" (independent contractor viable) or "use this classification" output without an explicit yes to that question. An analysis marked DRAFT for attorney review is still allowed, so a non-lawyer can get the working analysis and take it to counsel.